Halfway through planning a move of old code from one language and repository to another, a backend lead notices that his AI assistant sees only the project open in his editor. He wonders whether other teams have run into this.

Money Forward, a Japanese cloud-based financial software company, did. Anthropic's case study on the company says its engineers already had experience with AI coding tools but met limitations that went deeper than compatibility with an IDE, the editor environment where developers work. When the team needed to migrate code, the existing tools hit a wall because they only understood single projects within one IDE.

Claude Code, by contrast, understood and navigated the full context across languages and repositories, according to the case study. That cross-repository context is the difference the lead can test against his own migration.